A data scientist exported an API key in her shell, and Claude Code in the terminal picks it up. She then opens Claude Desktop and a cloud session, and neither uses the key.

This is expected. The `ANTHROPIC_API_KEY` and `ANTHROPIC_AUTH_TOKEN` environment variables, along with the `apiKeyHelper` setting (a shell script that returns an API key), apply to the Claude Code CLI and to the surfaces wrapping it. Those include the VS Code extension, the Agent SDK, and GitHub Actions.

Claude Desktop and cloud sessions neither read those variables nor call the helper. They authenticate with OAuth. The one exception is a desktop session running a third-party inference configuration, which authenticates with that configuration's credential. To work with her exported key, she should stay in the CLI or one of its wrappers, such as VS Code.